An entry in `mcp.private_hostnames` lets self-hosted Claude Managed Agents reach a Model Context Protocol (MCP) hostname that resolves to `10.0.0.0/8`, `172.16.0.0/12`, or `192.168.0.0/16`. It carries no port, and the name must also appear in `mcp.allowed_hostnames`:

```yaml
mcp:
  allowed_hostnames:
    - mcp.internal.example.com
  private_hostnames:
    - mcp.internal.example.com
```

Apply the change after editing. Only mark a name private when its DNS records are under your control, since their controller can point your server at other private addresses in your network.